`onSubscribeUserFail` is a callback of `ICustomizedVideoContainerEvent` in the Zoom Windows Meeting SDK, and it fires when video subscription fails for an element. Its first parameter is a `ZoomSDKVideoSubscribeFailReason`. The partner-built Zoom plugin's guide lists six values for that reason: `ViewOnly`, `NotInMeeting`, `HasSubscribe1080POr720`, `HasSubscribeTwo720P`, `HasSubscribeExceededLimit` and `TooFrequentCall`.

```cpp
void onSubscribeUserFail(ZoomSDKVideoSubscribeFailReason fail_reason, IVideoRenderElement* pElement) override;
```